Screening slots for a film festival are assembled by several agents at once. One asks the festival's database for a film's runtime within seconds, yet the app responds only much later, because it waits for the whole job to go quiet before handling requests.

The delay comes from how Claude Managed Agents (beta) reports status. A multiagent session turns `idle` only when none of its threads is `running`. While the venue agent keeps working, the session stays `running`, so `session.status_idle` can arrive long after the subagent made its call.

Nothing requires the client to wait for that event. The subagent's custom tool call is cross-posted to the primary thread, the stream at `/v1/sessions/{session_id}/events/stream`, as `agent.custom_tool_use`. Act on each call's outcome as soon as that event arrives, and return results with `user.custom_tool_result` and its `custom_tool_use_id`.